The operations head of a small design agency emails a ZIP file to each employee whenever the agency's Claude workflow changes, and everyone loads it by hand. Whether that chore is avoidable depends on the plan. The workflow is a skill, and on plans other than Team and Enterprise, each person uploads skills to their own account.

Claude Team and Enterprise plans offer three other routes. An organization owner can provision skills for all users through organization settings. Individuals can share a skill with colleagues, if an owner has enabled sharing. Individuals can also publish a skill to the organization, if an owner has turned on publishing. On a Team plan, the agency's owner could provision the skill once for everybody and retire the emails.